`Ctrl+R` in Claude Code starts an interactive reverse search through command history. The `Up` and `Down` arrows, or `Ctrl+P` and `Ctrl+N`, navigate that history. When the input spans more than one visual row, whether wrapped or multiline, these keys first move the cursor within the prompt, and history navigation begins once the cursor is on the first or last visual row and you press again. While messages are queued, `Up` from the first row takes them back instead.